An IT trainer named Kofi is preparing a session for office staff on keeping a to-do list with Claude. He wants to explain which kinds of requests should bring the list-keeping instructions into play.

The answer is in the front matter (the metadata block at the top of the file) of the task-management skill in the productivity plugin from anthropics/knowledge-work-plugins:

```yaml
name: task-management
description: Simple task management using a shared TASKS.md file. Reference this when the user asks about their tasks, wants to add/complete tasks, or needs help tracking commitments.
user-invocable: false
```

The skill is marked `user-invocable: false`, and its description names three occasions for referencing it: the user asks about their tasks, wants to add or complete tasks, or needs help tracking commitments. Kofi can therefore teach staff with everyday requests that the skill itself lists, such as "what's on my plate" or "remind me to".